Rafael tutors students in Spanish and uses an AI assistant to plan lessons. He wants past planning chats kept somewhere he can return to, and he asks his tech-savvy sister which actions an agent could take on saved chats.

She points him to Meko, a Claude marketplace plugin that saves AI conversations as part of the shared context it stores. Six of Meko's tools carry the conversation_ prefix:

```
conversation_create
conversation_add_message
conversation_get
conversation_list
conversation_update
conversation_delete
```

The names cover creating a conversation, adding a message, getting a conversation, listing conversations, updating and deleting. Of Meko's tools, only conversation_add_message refers to a message in its name. Saving conversations matters in Meko because it extracts facts from them into searchable memory, so Rafael's earlier planning would not need to be reprocessed from scratch.